**New to this. In Claude Managed Agents, what's the practical difference between `always_allow` and `always_ask`?**

A permission policy decides what happens when the agent calls a tool, and these two give opposite fixed answers.

Under `always_allow`, the tool executes automatically and nobody is consulted. (A custom tool's call goes to your application marked `allow`, since your code runs it.)

Under `always_ask`, the session stops and emits a `session.status_idle` event whose `stop_reason.type` is `requires_action`. It stays paused until you send a `user.tool_confirmation` event:

```json
{ "type": "user.tool_confirmation", "tool_use_id": "sevt_abc123", "result": "allow" }
```

The `sevt_...` value is the ID of the event that triggered the request. Async tools are an exception: only the call asking for confirmation waits, and `session.status_idle` might not arrive.